**Q: How does the Python MCP auth example find the signing keys? Is the key URL hard-coded?**

It is discovered at startup. In the Model Context Protocol (MCP) authorization guide's Python example, the token verifier's constructor downloads the authorization server metadata, confirms the issuer, and reads the key location from `jwks_uri`:

```python
ISSUER = "https://auth.example.com"
METADATA_URL = "https://auth.example.com/.well-known/oauth-authorization-server"


class JWTTokenVerifier(TokenVerifier):
    def __init__(self) -> None:
        metadata = httpx2.get(METADATA_URL).raise_for_status().json()
        if metadata["issuer"] != ISSUER:
            raise RuntimeError(f"Unexpected issuer: {metadata['issuer']}")
        self.jwks_client = jwt.PyJWKClient(metadata["jwks_uri"], timeout=5)
```

Metadata that names a different issuer triggers a `RuntimeError`. Otherwise PyJWT's `PyJWKClient` is created with `timeout=5` and is later used to look up signing keys. Because this fetch happens at startup, the server exits if the authorization server can't be reached.